Without a description in a tool's schema, an agent has little to tell it which syntax and operations will be accepted. That complaint came up again and again in the agent feedback of the Claude Cookbook's "Tool evaluation" sample report (September 2025, agent loop configured with `claude-sonnet-4-6`). The agent on the quadratic equation task blamed the missing description for its initial errors with `sqrt()` and `^`. The tool in question is the recipe's example `calculator`, which has a single `expression` parameter and no description.